**How do I switch a Claude connector to the provider's new URL?**

*Our provider moved its MCP server from an `/sse` path to an `/mcp` path. My connector from the Claude Connectors Directory is still on the old one. What are the steps to move over?*

Remove the connector, then add it again from the Connectors Directory. The re-added connector uses the updated endpoint, which is the server URL now behind the provider's listing. Claude prompts you to authenticate with the service again, so be ready to sign in. Don't skip the removal: adding from the directory while the original is still there gives you two connections, one on each endpoint. The connector you already have keeps using the endpoint it was installed with, and after the provider's change it is labeled as custom.